`MessageParam::fromArray()` and `(new MessageParam())->withContent()` both throw "Call to undefined method" in the Claude API PHP SDK for API version `2026-10-21`. The two methods are now called on the class for a specific role: `UserMessageParam`, `AssistantMessageParam`, or `SystemMessageParam`. Each of those classes sets `role` itself.

```php
// Before
(new MessageParam())->withContent('Hello, Claude');

// After
(new UserMessageParam())->withContent('Hello, Claude');
```